A school's IT administrator, Fatima, wrote a Claude tool that marks a classroom projector as checked. It writes data, but it never wipes anything out, and running it twice for the same room has the same outcome as running it once. She wants to state both properties.

The Python Agent SDK's `ToolAnnotations`, passed as the `annotations` argument of `tool()`, has a behavioral hint for each. `destructiveHint` defaults to `True`, meaning the tool may perform destructive updates, so she sets it to `False`. `idempotentHint` defaults to `False`; `True` means repeated calls with the same arguments have no additional effect.

```python
from claude_agent_sdk import ToolAnnotations

hints = ToolAnnotations(readOnlyHint=False, destructiveHint=False, idempotentHint=True)
```

Both hints are meaningful only when `readOnlyHint` is `False`, its default. That fits her tool, since it modifies its environment. Clients shouldn't base security decisions on these hints.